**I expected Claude CMEK to need an asymmetric key pair. Which key type should I actually pick in the Google Cloud console?**

Pick a symmetric key. For customer-managed encryption keys (CMEK) with Google Cloud KMS, go to the Key management page in the Google Cloud console and open a key ring, or create one in a location such as `us-east5`. Click **Create key**, enter a name, and select these options:

| Setting | Value |
|---|---|
| Protection level | HSM |
| Key material | Generated key |
| Purpose | Symmetric encrypt/decrypt |
| Algorithm | Google symmetric key |

Before clicking **Create**, open **Additional settings** and add the label `anthropic-org-<ORGANIZATION_UUID>` with the value `true`, using your Anthropic organization ID in lowercase.